**Tunneled MCP servers on Claude Platform: where they can be used**

A tunneled MCP server is an upstream Model Context Protocol server that Anthropic reaches through an MCP tunnel. Once the Anthropic Helm chart has installed the tunnel stack on a Kubernetes cluster, the server can be attached to a Managed Agent or to a Messages API request. Both use a URL of this form:

```
https://<route>.<your-tunnel-domain>/<path>
```

Here `<route>` is a key from `gateway.config.routes` in the chart's values, and `<path>` is whatever the upstream server serves at. MCP tunnels on Claude Platform are in research preview, with access granted by request.